No separate request field is needed for pictures, documents or search results when a C# program builds a user turn for the Claude API. Each item becomes a content block: an `ImageBlockParam` for a picture, a `DocumentBlockParam` for a document, a `SearchResultBlockParam` for a search result, and a `TextBlockParam` for the typed question. The SDK collects these blocks in one place, the `List<ContentBlockParam>` assigned to the `Content` of a `UserMessageParam`.